An architecture firm invites outside contractors into Slack as guests. Its developer is about to run the first job that makes Claude's Slack settings match a config file, and she assumes the worst outcome is a stale instruction.

A sync through the Claude Tag API (beta, Claude Enterprise organizations only) can do more: it can end running sessions or let Claude answer where it didn't before. Since a sync clears whatever the file doesn't declare, she should review the planned changes for three cases first:

* Changing a guest policy, which sets what Claude does while a Slack guest is present, can end running sessions.
* Clearing a stored `false` can turn Claude on.
* Clearing a guest policy of `restrict` can let Claude answer while a Slack guest is in the channel.

Declaring the `false` and `restrict` values she wants to keep prevents the job from clearing them.